# Troubleshooting: streams cut off when a Claude apps gateway replica stops

**Symptom.** Long responses end early during a rolling restart or a scale-in of the Claude apps gateway, and the gateway log may show a warning containing `drain window over after`.

**Background.** An orchestrator stops a replica by sending `SIGTERM`. Gateway v2.1.274 or later responds by draining: it accepts no new connections and gives requests and streams already in flight a drain window, 25 seconds by default, in which to finish. Whatever is still open at the end is closed, and the warning is logged.

**Check 1: the version.** Draining requires gateway v2.1.274 or later.

**Check 2: the window is too short.** On Kubernetes and Amazon ECS, raise two values together. Set the `CLAUDE_GATEWAY_DRAIN_TIMEOUT_MS` environment variable on the gateway container to a positive whole number of milliseconds:

```
CLAUDE_GATEWAY_DRAIN_TIMEOUT_MS=110000
```

Also raise the orchestrator's grace period, which is `terminationGracePeriodSeconds` on Kubernetes and `stopTimeout` on Amazon ECS.

**Check 3: the orchestrator kills the gateway first.** Both platforms default to a 30-second grace period. It has to be at least 5 seconds longer than the drain window, or the gateway is killed before the drain finishes. A 110-second window therefore needs 115 seconds or more. On Kubernetes, add the duration of any `preStop` hook too, since the grace period begins counting before the hook runs.

**Check 4: the platform sets a ceiling.** Amazon ECS on Fargate allows a `stopTimeout` of at most 120 seconds. Cloud Run stops an instance 10 seconds after `SIGTERM`, so open streams there get 10 seconds at most, regardless of the drain window you configure.